**Q: A bug in our code let a blank value slip into the `user_profile_ids[]` list, and a bucket came back that belongs to no customer of ours. It's our own. Why?**

An empty entry has a meaning in that filter. On `GET /v1/organizations/external_storage`, the Admin API call that lists buckets registered for Enterprise Frontier Safeguards (EFS), an empty entry in `user_profile_ids[]` matches storage that you hold yourself. The Admin API's name for these buckets is External Storage. If the lookup should return only customers' buckets, strip blank values before sending the request. If you want storage held by your own organization, the empty entry is the way to match it. The filter accepts up to 10 IDs.